A Claude Enterprise organization has two paths to bring coding sessions under Anthropic's Business Associate Agreement (BAA). Qualified accounts can enable zero data retention (ZDR). Alternatively, the Primary Owner can apply the HIPAA configuration to local-mode Claude Code and Cowork, which enabling HIPAA alone does not do. Either path makes two surfaces eligible: the Code tab of Claude Desktop, and Claude Code in the terminal via Claude Enterprise sign-in.